**Claude Tag channel membership as an access grant**

Adding Claude Tag to a Slack channel is treated by Anthropic's data team as an access grant. Claude Tag, the foundation of Anthropic's data analytics agent in Slack, queries the warehouse as a service account, so putting it in a channel in effect gives that channel's members read access to whatever the agent can query. According to the team's August 13, 2026 article, Anthropic made this explicit: a data-team member adds Claude to a channel, and the data team owns the list of channels.